# Delegating Claude Tag on Enterprise: admin or channel manager?

An Owner on an Enterprise plan can hand off administration of Claude Tag (Claude in Slack channels) in two ways.

**Choose a Claude Tag admin for broad administration.** This is a member given the `Claude Tag Admin` permission. They can:

- create and edit access bundles (packages of connections, repositories, domains, and plugins) and attach them to the organization, a workspace, or a channel
- change workspace and channel settings, such as instructions and the default model
- switch Claude Tag on or off for every channel, a workspace, or one channel
- set the guest setting to `Restrict` or `Channel only`
- manage channel managers, but only if their role also sets Identity & Access to `Can manage`

Moving a current Admin to a Custom role takes them off the built-in Admin role, so add the other permissions they need.

**Choose a channel manager for assigned channels.** They can create a bundle for an assigned channel and edit its connections and plugins, but not its repositories, domains, or instructions. They also edit the channel's own instructions and default model and, from its `Configure` page, repositories their own GitHub account is an admin of. Organization and workspace settings are read-only for them, and they can't pair a workspace.

**Keep an Owner involved for the rest.** Neither role covers these:

- the switch at the top of the Claude Tag page that turns it on or off organization-wide
- `Allow direct messages`
- `Who can tag Claude`
- pairing or disconnecting workspaces
- channel name rules and the bundles on them
- `Channels Claude can search`
- `Full access` or `Inherit` for guests